**Troubleshooting: a scheduled run started but never finishes**

*Applies to:* Claude Managed Agents scheduled deployments (beta, `managed-agents-2026-04-01`), which create agent sessions on a cron schedule.

**Symptom.** The schedule fired, yet the expected work has not appeared, and nothing seems to be moving.

**First check: was a session created?** Each trigger attempt leaves a deployment run record with a `drun_` ID. If its `session_id` is null, the session was never created; read `error.type` and `error.message` for the reason. If `session_id` is set, creation succeeded and the stall is inside the session. To load one record, call `GET /v1/deployment_runs/{deployment_run_id}`, or `client.beta.deployment_runs.retrieve(run_id)` in Python. If a `deployment_run.*` webhook alerted you, the ID to use is in `data.deployment_run_id`.

**Likely cause: an unanswered approval.** A scheduled run fires with no client attached. Some tool calls pause until someone approves them:

- calls under `auto` when no determination was reached
- calls under `always_ask`, which is the default for MCP tools

With nobody connected to respond, the run waits indefinitely.

**Fix.** Answer these calls from a webhook handler for `session.status_idled`. The handler stands in for the client that an interactive session would have.

**If the handler exists and was never called.** Look at whether the deployment was created with `async_tools` set to `{"type": "enabled"}`, which gives each run's session async tools and changes how a client answers calls. In that configuration `session.status_idled` might not fire for a call awaiting approval. Keep the webhook handler, and in addition list the events of sessions that are `running` to find calls that still need an answer.